**Q: We're about to shut off Claude Approvals, and several open PRs already have an approval from Claude. If someone pushes more commits in the meantime, does that approval still count?**

It can. GitHub can continue to count Claude's approving review after a new push, until you dismiss that review. To prevent this, turn on GitHub's **Dismiss stale pull request approvals when new commits are pushed** setting wherever GitHub requires approvals.

This is the first step of turning off Claude Approvals, the check that reports who still has to approve a pull request. Do it before you remove the required check and before you turn Approvals off. The setting doesn't replace the final step, which is dismissing Claude's review on each open pull request that Claude approved.